A comic-book archive's maintainer had heard that the server could vet each action of her renaming agent. On the first run, it rewrote filenames and ran shell commands with no check and no prompt. Her configuration was just this:

```json
{ "type": "agent_toolset_20260401" }
```

In Claude Managed Agents, that is the expected result. The agent toolset, which supplies built-in tools such as `bash`, `write` and `edit`, defaults to the `always_allow` permission policy, so its tools execute without approval. The policy she had in mind is `auto`, where the server evaluates every call and runs it, denies it or pauses for approval. It is the recommended choice for this toolset, but it is never on by default. She has to write it out, and the same recommendation starts with both web tools off:

```json
{
  "type": "agent_toolset_20260401",
  "default_config": { "enabled": true, "permission_policy": { "type": "auto" } },
  "configs": [
    { "name": "web_fetch", "enabled": false },
    { "name": "web_search", "enabled": false }
  ]
}
```